**Q: I assumed the MCP Transports Working Group only dealt with wire formats. So stateless operation must be someone else's job, right?**

That assumption is too narrow. The Model Context Protocol (MCP) Transports Working Group also covers what it calls transport-adjacent protocol architecture: message-flow concerns that span the whole protocol and are required for bindings to be scalable and interoperable. Stateless operation is explicitly one of them. The others named are request association, per-request metadata, and migration away from legacy initialization and transport-session models. Note the word "transport" in that last item. The meaning of an application session and application state are application-layer behavior, and those remain outside this group's scope.